# Decision guide: what to do with a literature map after Claude draws it

Once Claude has drawn an argument map of your papers inline in a conversation, with clusters of papers grouped by claim and tension lines between camps that disagree, there are three ways to carry it forward. Choose by what you need next.

| You need | Do this | Result |
|---|---|---|
| A picture of the map as it stands | Hover over the map | Options to copy it as an image appear |
| A map that grows with your reading | Ask Claude to turn the map into an artifact | The map stays live for further iteration |
| Text for the literature review | Ask Claude to draft the "state of the debate" section | A draft outlined by the map |

**Copy an image** when the current version is all you want. The copy options show up on hover.

**Make it an artifact** when the review is still in progress. As an artifact, the map is something you can keep iterating on across the whole review. If another paper turns up next week, you add that one and have Claude redraw, with no need to upload the rest of the set again.

**Ask for a draft** when the map matches how you see the field and you are ready to write. Claude uses the map's structure as the outline, giving one paragraph to each cluster and one to each tension line. The draft is a starting point that you then edit.